**Q: With no completion notification in MCP 2026-07-28, how does my client find out the user finished the URL step? And how does the server match things up?**

The client retries. Under the Multi Round-Trip Requests pattern of the 2026-07-28 Model Context Protocol (MCP) revision, a server that needs more input returns an `InputRequiredResult`, and the client later sends the original request again. For an out-of-band URL mode elicitation, that retry is how the client learns the outcome, so a server-initiated completion signal and its correlating `elicitationId` no longer fit the protocol and were removed. A server that needs to correlate an elicitation across retries encodes its own identifier in `requestState`.